A pixel pet that wiggles while Claude is thinking, a pocket weather report, and a magic 8-ball that gives an answer when someone shakes it were all suggested as projects for one device, the M5Stack Cardputer. Someone who wanted one would tell Claude what to build, using Claude Code. These three examples appeared on the page for the Makers Station at Code w/ Claude 2026.